Step 4 of customer-inquiry-intake, a skill in Anthropic's Claude for Manufacturing plugin, checks manufacturability before anything goes to the customer. It compares the RFQ, on whatever has been stated so far, with the plant's known constraints: materials, processes, size envelope, demonstrated tolerance capability and certifications held. The envelope and the tolerances read off the drawing are treated as stated requirements, each with its source. A 0.002 in true position read from KC-2, a key characteristic labelled on the drawing, is therefore checked against demonstrated capability like any other stated requirement.